When you try Claude Platform on AWS from Claude Desktop on 3P with one shared, long-lived key, that key has to come from the AWS Console, since a Claude Console key won't work. With **Credential kind** set to **Static API key**, paste it into the field labeled **AWS API key**. Be aware that exporting the configuration writes the value as plain text, and that the Enterprise Admin Console doesn't store API keys. The field's configuration key is `inferenceAnthropicAwsApiKey`.